**Confirming that a URL is baked into the copilot-kit-ag-ui web build**

Whether a URL has been written into the compiled web app of Anthropic's copilot-kit-ag-ui demo (claude-quickstarts repository) can be settled with a search: grep the `web/dist/assets` directory for it after building. A match shows build-time baking, meaning the value was fixed when `npm run build` ran. The demo's `verify` skill supplies the URL on the build command, in place of the `...` below, through the variable `VITE_COPILOT_RUNTIME_URL`:

```sh
VITE_COPILOT_RUNTIME_URL=... npm run build
```